**Q: I'm new to QA. Is Capitec using Claude to test software too, or just to write it?**

Testing is part of it. Anthropic's customer story on Capitec says the South African bank is investing heavily in agentic testing, meaning testing carried out by an AI agent. In that work, the story reports, Claude has already found faults that no human tester would have tried. This sits alongside the bank's other engineering uses of Claude: its developers work in Claude Code, and Claude screens every code commit before a human reviewer sees it, sending at least half back for missing the bank's standards.